AI Fluency for students, a course on Claude Academy, takes the 4D framework and applies it to student life. The four Ds are delegation, description, discernment, and diligence. Through this framework the course helps students build AI fluency skills for learning, career planning, and academic success, with responsible AI collaboration as the means.